Yuki joined a logistics project last week and has been asked to edit one entry in its written specification. She does not know the house rules for how that document is maintained or how it gets turned into working software, and she wants them in place before she touches anything.

Her project uses SpecSheriff, a Claude marketplace plugin that holds a specification, its tests and its code to one another. The skill she needs is named spec. It contains, in the listing's words, "The guidelines that say how this project's specification is kept and implemented." SpecSheriff calls the units of a specification nodes, and the listing says to load the spec skill before writing or changing a node. That is one of several cases it gives for loading the skill, so Yuki's edit qualifies: spec is loaded first, and the change to the node comes afterward.